The Software License Agreement: Claude Managed Agents Server is the license for the server software in self-hosted Claude Managed Agents. That software is what you run on your own infrastructure to serve the API, run the agent loop, and store agents, sessions, and session history. The agreement is published at https://www.anthropic.com/legal/self-hosted-managed-agents-license.